**New Entra admin here. I'm looking for Claude's Microsoft 365 connector in the admin center and can't tell what it's called. Where is it?**

Open **Enterprise applications** in the Microsoft Entra admin center at entra.microsoft.com. Claude's Microsoft 365 connector appears there as two apps: **M365 MCP Server for Claude** and **M365 MCP Client for Claude**. If **M365 MCP Server for Claude** doesn't show up in the list, remove the application type filter and look again. Which app you need depends on the job. Revoking a Microsoft permission is done on the **Permissions** page of the Server app, while limiting who can connect takes the same changes on both apps.